**Design note: who gets a keypress in Claude Code, the field or the binding**

Claude Code lets a user bind a bare letter, a digit or Space to an action in `~/.claude/keybindings.json`. Such a key could either type a character or run the action, and Claude Code resolves this differently in two places.

*Text fields inside dialogs and panels.* The field has priority. An example is the `Other` answer to a question Claude asks. While such a field has focus, a printable key pressed without Ctrl, Alt or Cmd is delivered to the field and is never compared with the bindings, so the bound character can still be typed.

Three kinds of keys keep running their bindings even then:

- keys that produce no character, such as Enter, Escape, Tab and the arrow keys
- any key held with Ctrl, Alt or Cmd
- the second keystroke of a chord (a multi-key sequence) that has already started

*The main prompt.* The bindings have priority. Each key is checked against the active contexts, such as `Chat`, and is typed only if no binding claims it.

*A consequence for vim mode.* Users of vim mode can bind a key to `select:cancel` in the `Select` context to close a single-select question from its `Other` row. A bare letter or digit would land in the row as text, so the key should be one pressed with Ctrl or Alt:

```json
{"bindings": [{"context": "Select", "bindings": {"ctrl+q": "select:cancel"}}]}
```

That binding does not cancel in screen reader mode or in questions that allow several selections.